Proxy impersonation, in the security model of Claude Enterprise MCP tunnels, means that an attacker runs a proxy Anthropic trusts and reads your requests, OAuth tokens included. Any one of these sets of credentials makes it possible:

- A connect token together with a setup token.
- A connect token together with the private key of your certificate authority (CA) or of your server certificate.
- The account of an Owner (Owner or Primary Owner).

The tunnel's TLS session, which encrypts traffic from Anthropic to your proxy, does nothing to stop this attack.